A model that was available or cheap earlier may since have been retired or repriced, and a new provider may have appeared. To avoid working from stale assumptions, Claude is told to look up the current models before picking between alternatives, with commands such as these:

```bash
quickdesign video models
quickdesign cost --category video
```

This runtime-discovery rule belongs to the QuickDesign CLI skill, and it exists because QuickDesign's model registry is driven by a database that changes over time.